Cedric runs IT for a public health lab. The lab's sample tracking service is linked to Claude through an app he registered with the sign-in provider. He wants to try a shared token for an afternoon, then switch back if it doesn't suit.

He can make the change by editing the Claude for Government connector, the link to the service's MCP server, on the **Connectors** card at **Settings > Config**. The switch has a cost: changing the authentication method clears any stored secret and the app details saved for **OAuth (pre-registered app)**. Moving to **Header (shared secret)** therefore clears his saved app details, and moving back clears the stored token. Cedric should have the client ID and other app details at hand first, because he will need to enter them again.